To build a deterministic Zoom backend on APIs alone, a developer can chain skills from the Zoom plugin in Anthropic's knowledge-work-plugins repository. App auth and the token lifecycle come first, through `zoom-oauth`. Create, read, update and reporting endpoints follow through `zoom-rest-api`, and `zoom-webhooks` is added only if async event processing is needed. The plugin's "APIs vs MCP Routing" guide calls this chain Pattern A, the API-only deterministic backend.